A desktop support engineer at a charity is chasing slow-loading chats in Outlook. He wants to know how much Anthropic's activity data says about which mail app and browser a volunteer was using.

Claude for M365 puts limited details of this kind on its usage events. In Outlook, most events name which Outlook app is in use. Events about the add-in's databases carry the browser's family, such as Edge, and its major version. They are sent when a database is created, opens slowly, opens without its tables, or refuses to open, or when a page stops using one until the page reloads. The event sent when a read, save, delete, or other operation on saved chat history fails carries the browser's family.

These events keep nothing else of the browser's user agent. Sentry error reports are separate: with a Claude account sign-in, they carry the whole user agent string.